**Several Kubernetes service accounts share our `inference` namespace on EKS, but only one of them should reach the Claude API. How do I write the subject?**

Give the Workload Identity Federation (WIF) rule the exact namespace and name, in the form `system:serviceaccount:<namespace>:<name>`, with no `*` anywhere after the `system:serviceaccount:` prefix. For a service account called `inference-worker`:

```json
"match": {
  "subject_prefix": "system:serviceaccount:inference:inference-worker",
  "audience": "https://api.anthropic.com"
}
```

Avoid `system:serviceaccount:inference:*` in your situation. The trailing `*` makes the value a prefix match that takes in the whole namespace. That form is suitable only when every service account in the namespace should map to the same Anthropic service account, and yours should not.